**Memories in a Claude API memory store have paths like files do. Should I use the path as my key when I want to update or delete one?**

Use the ID. To retrieve, update or delete a memory in a memory store (a beta feature of the Claude API), you pass the memory's ID, a value such as `mem_011CZkZ9X2dpNyB6YbtxvB6e`. The ID stays the same when the memory's path changes, so it keeps identifying the same document. If a memory at `/preferences/formatting.md` gets a different path, a reference based on the old path goes stale, but the stored ID still works.

You can find each memory's ID in the `id` field of the `memory` objects returned by List Memories, `GET /v1/memory_stores/{memory_store_id}/memories`.